**Q: My understanding is that Doppel, the Claude-powered product on Claude Marketplace, is basically just an email filter. Is that right?**

No, email is only one part of it. According to its Claude Marketplace listing, Doppel is a social engineering defense platform that combines three defenses, each with a different job. Digital Risk Protection dismantles attacker infrastructure. Email Security defends the inbox. Human Risk Management hardens the people and agents that attackers target. So the listing describes one defense aimed at the attacker's own infrastructure, one aimed at incoming mail, and one aimed at the humans and AI agents on the receiving end of an attack.